An IT team that distributes software to Windows and macOS computers through MDM, short for mobile device management, can put Claude on those machines the same way. The product it deploys is Claude Desktop. Beyond installation, the team can apply managed configuration and can use extension allowlists, which name the permitted extensions, as part of a Claude Enterprise rollout.